Clearing the transcript view with a keyboard shortcut in fullscreen mode was a behavior that Claude Code added in 2.1.260 and took back in 2.1.280. After the revert, pressing the shortcut redraws the screen again and no longer clears the view. The keys concerned in Anthropic's coding tool are `ctrl+l` / `cmd+k`.